**MCP server starts during development but fails after install**

You wrote a Claude Code plugin, and its MCP server runs when you load the source directory with `--plugin-dir`. After installation, the same server fails. Installing makes Claude Code copy the plugin into its cache, so any path that was valid only from the source directory no longer resolves. The fix for files that live inside the plugin is to write their paths with `${CLAUDE_PLUGIN_ROOT}`.